A product team runs an internal dashboard that tracks spending for a price comparison tool. To learn how often Claude went online, the developer scans each answer for phrases like "I'll search for", which is unreliable.

The Claude Messages API reports the count directly when the web search tool is used. The number of searches is in `usage.server_tool_use.web_search_requests`, next to the token fields:

```json
{
  "usage": {
    "input_tokens": 105,
    "output_tokens": 6039,
    "cache_read_input_tokens": 7123,
    "cache_creation_input_tokens": 7345,
    "server_tool_use": {
      "web_search_requests": 1
    }
  }
}
```

This response used one search. The dashboard can log `web_search_requests` beside `input_tokens`, `output_tokens`, `cache_read_input_tokens` and `cache_creation_input_tokens`. Both kinds of figure matter, because web search usage is charged in addition to token usage. On the Claude API, the search fee is $10 USD per 1,000 searches.